**Review comments on a pull request from a `/claude-api hillclimb` run**

The pull request below closes a `/claude-api hillclimb` run, in which a Claude-powered app was tuned over several rounds against a fixed eval. The run scored all cases together, with no train/test split. These are the reviewer's notes.

**On the headline.** The description presents the score gain as a plain result. With no split, the figure you have is the delta across the whole set, and it needs the label **directional**. Please add that word next to the number.

**On the pasted transcripts.** The PR description is the right home for the short text report, because a PR was requested. Without one, the report would be a markdown file. The description currently reproduces long transcripts and case-by-case results, though. The text report is meant to accompany `report.html`, so remove the pasted material and point readers to that file.

**On `report.html`.** The copy in this branch was built before the last round. It has to be regenerated once more at the end of the run, as it is the artifact people open for per-case detail. You used the lite builder, so the description should refer to trace files. Transcripts in a viewer come with the full builder.

**On `narrative.md`.** The summary sits above the status table, and one part is missing. Move the final status table to the top. The executive summary follows it with four parts: Recommended change, Versus baseline, Why trust this, and What else was tried. The last of those is the one absent from this draft.